Code written for an earlier Claude model may control thinking manually, and that approach deserves a second look when a verified organization ports it to Claude Mythos 5. With Claude Mythos 5 the model chooses its own amount of thinking, steered by effort, in a mode listed as "Adaptive (always on)". The manual approach from earlier models, built around `budget_tokens`, goes by the name extended thinking.